Both Claude buttons of Claude Platform OAuth (beta, subject to change), the sign-in button and the Linked billing button, share a single design. Their sample HTML matches everywhere except the `href` and the words. With the identical logo shortened to a comment, the pair looks like this:

```html
<a class="claude-button" href="/auth/claude">
  <!-- Claude logo SVG -->
  Sign in with Claude
</a>

<a class="claude-button" href="/claude/billing/link">
  <!-- same Claude logo SVG -->
  Link your Claude organization
</a>
```

The class name, the element and the inline SVG logo are the same in each.